`BetaBrowserStateTabEntryParam` describes one open tab in the state report that a Python driver for Claude's beta browser toolset returns. An entry carries `tab_id`, `title`, `url`, and `active`. The type is imported from `anthropic.types.beta`, and Anthropic's example driver builds one entry per tab of its `backend`, the wrapper around a browser automation library:

```python
from anthropic.types.beta import BetaBrowserStateTabEntryParam

BetaBrowserStateTabEntryParam(
    tab_id=tab.id,
    title=tab.title,
    url=tab.url,
    active=tab.id == self.backend.active,
)
```